Mei connects her weather MCP server to the MCP Inspector web client and finds a place to call tools but nowhere to preview her prompt templates. She suspects that the Inspector is broken.

The more useful thing to check is which capabilities her server reported, because four tabs each depend on one:

| Tab | Capability | Use |
| - | - | - |
| **Tools** | `tools` | Browse schemas, fill arguments, call, inspect results |
| **Prompts** | `prompts` | List prompts, supply arguments, preview generated messages |
| **Resources** | `resources` | Browse, read and subscribe to resources |
| **Logs** | `logging` | Server `notifications/message` output and the log level control appropriate to the connection's protocol era (legacy or modern) |

Mei sees Tools because her server reports `tools`. The Prompts tab appears once the server reports the `prompts` capability.